**I always thought a Claude model has one input price no matter how big the prompt is. So spend divided by tokens should hand me that price, right?**

Not for every model. Some Claude models have long context pricing, where the price changes with prompt length; Anthropic's Pricing page describes it. For such a model, a rate computed with the Usage and Cost Analytics API, by dividing cents from `GET /v1/organizations/analytics/cost` by token counts from `GET /v1/organizations/analytics/usage`, has to be checked against the Pricing page before you use it. Grouping both reads by `context_window`, on top of `model` and `service_tier`, is part of the derivation wherever prices differ by it, and the Pricing page check is still required afterwards.